SEP-985, the 2025-07-16 Model Context Protocol (MCP) proposal on protected resource metadata, did not copy RFC 9728 exactly. Where the RFC says a protected resource MAY return the WWW-Authenticate header, SEP-985 said MCP servers SHOULD return it. The stated reason was that the header makes other features easier to support, incremental authorization among them: a client requests a tool, lacks the needed scopes, and gets a WWW-Authenticate challenge indicating those scopes. SEP-985 is a Final, historical record, and the current MCP specification holds the binding requirements.